**Decision guide: change the effort level or change the Claude model?**

Two Claude API levers trade capability or dollars for seconds. Effort sets how many tokens a model spends, and model selection changes which model does the work. These questions help in choosing between them.

**Is the problem the amount written, or the speed of writing?** Reducing effort cuts token counts at some cost in capability, so calls end sooner, while output speed remains roughly the same. A smaller model usually does raise output speed and shorten time to first token. It may still fail to shorten the task if it writes several times as many tokens or needs more calls.

**Does difficulty vary between conversations, or within them?** When whole categories of traffic differ, assign each category its own model. When difficulty shifts from turn to turn in a single conversation, hold the model fixed and adjust effort.

**What happens if the model changes mid-conversation anyway?** The prompt cache begins again from nothing, and with many model pairs the first model's thinking is dropped. Per-message effort, which changes effort between user turns, leaves the cached prefix in place.

**Is moving upward an option?** Yes, for both levers: a higher effort level and a larger model are each worth testing. Each one costs money, however, and the amount it adds per task has to fit within the workload's cost limit.

Whichever lever looks right, validate it on an eval. These expectations give the direction of an effect, and its size depends on the model, the workload, traffic load, time of day and the network.